**Replacing the Agent Proxy key in Kubernetes**

A Kubernetes key replacement for Claude Code's self-hosted Agent Proxy moves the proxy pod onto a new Secret. Begin by confirming that the cluster still meets both conditions required for a proxy pod. Put the new Agent Proxy key in a new Secret, point the pod at that Secret, and roll out the changed pod spec. Wait for the rollout before you check the key. Downtime carries a risk: if the proxy stays down longer than a runner's lease, that runner can exit and interrupt its sessions.